**Q: Doesn't the Claude API always throw away thinking from past turns? Why would anyone need a feature to clear it?**

It depends on the model. On models that strip previous thinking blocks, the API drops them automatically when you pass them back after a completed tool use cycle. On models that keep previous thinking blocks, they stay in context unless you clear them.

Thinking block clearing covers that second situation. It is a context editing strategy for managing the thinking blocks left over from earlier turns of a conversation. One rule still applies during tool use: when you post tool results, include the entire unmodified thinking block that accompanies that tool request, including its signature.